**How to read Claude's Global-MMLU scores**

Claude's scores on Global-MMLU, a multilingual extension of the MMLU test set, serve one purpose: comparing languages inside a single model. They are not meant for ranking one Claude model against another, and each value is a percentage of that model's own English score. Small gaps carry little meaning, because any difference below about 1 percentage point falls within measurement noise.